**Is the learner workbook in the pK-12 Train the Trainer course another thing I'm supposed to present from?**

No, it isn't presenter material. Claude Academy's AI Fluency for pK-12 Train the Trainer course gives you three pieces, and they have different audiences. The deck and the facilitator guide are written for you, the trainer who leads the session. The learner workbook is the piece you hand over: it belongs with the people you are training. If you are sorting the kit before a workshop, keep the deck and facilitator guide for yourself and pass the workbook on to your learners.